**Q: I'm polling an environment for self-hosted work with the Anthropic TypeScript SDK, and my code assumes I always get a work object back. Is that safe?**

That assumption isn't safe, because the result can be null. The beta method `client.beta.environments.work.poll(environmentID, { ...params })` calls GET /v1/environments/{environment_id}/work/poll, and its return type is `BetaSelfHostedWork | null`. Check for null before using the value:

```ts
const work = await client.beta.environments.work.poll(environmentID, { ...params });
if (work !== null) {
  // work is a BetaSelfHostedWork here
}
```

In this snippet `client` is your SDK client, `environmentID` is the ID of the environment being polled, and `params` holds the request parameters. The positional argument for `poll` is the environment ID, not a work ID.